An admin at a robotics startup signs off on a Claude security setting and types an explanation into the box that appears. The developer who maintains the team's internal wiki is asked whether that note is kept, given that the company has zero data retention for Claude Code.

It is kept. The sign-off is an attestation on the Security posture page in claude.ai Organization settings, and the note is its comment, up to 2,000 characters. Anthropic stores a control's latest attestation and any comment saved with it. Anthropic stores attestations even if the organization uses customer-managed encryption keys, zero data retention for Claude Code, or a HIPAA-ready Enterprise plan.

Stored does not mean readable through the Compliance API. An Activity Feed activity never includes the comment or shows that one exists, and the Security posture results endpoint returns no comments either.